A language-practice chat app calls Claude Fable 5.2 with a model, a system prompt and messages, and never mentions thinking in the request. The developer wants to test whether the model's earlier reasoning stays valid across turns, but the test needs a `thinking` object, and he worries that adding one puts the model in a different mode from production.

On Claude Fable 5.2, a Messages API request with no `thinking` key already runs with `{"type": "adaptive"}`. Writing that type out explicitly matches what his app has been getting all along.

He can then attach the setting for preserved thinking, the check that history before a replayed `thinking` block is unchanged:

```json
"thinking": {"type": "adaptive", "block_binding": {"prefix_mismatch_behavior": "drop_block"}}
```

The `block_binding` part is in beta and needs the header `anthropic-beta: thinking-binding-controls-2026-08-01`.